The root-cause-capa skill's reference, in Anthropic's Claude for Manufacturing plugin, contrasts symptoms with root causes using three pairs. "The operator misread the print" is a symptom; beneath it, two revisions were in circulation and the shop copy was uncontrolled. "The tool was worn" sits above a tool-change interval that was set for a different material. "The gage read wrong" traces to a calibration that lapsed without anything flagging it.